Before every client meeting, an account executive spends a long stretch gathering background and preparing notes. Down the hall, a colleague assembles the same kinds of company documents week after week. Both want to know whether their chores are the sort Claude could take over.

Anthropic's webinar "Agent Skills: Transform Claude from Assistant to Specialized Agent" names both jobs directly. It cites customer prep work and enterprise document creation as examples of tasks that used to take hours and that Agent Skills can automate. Skills, as the webinar describes them, encode an organization's workflows and expertise so that Claude can act as a specialist. It presents three kinds of work as the cases for using them: specialized tasks, repeatable workflows and complex multi-step processes. The two colleagues can check their own work against those three categories.